**Which algorithm does the Claude API use for rate limiting? Fixed window?**

No, it uses the token bucket algorithm. A fixed window counts usage within an interval and resets the counter when the interval ends. The Claude API doesn't reset your capacity at fixed intervals like that. Capacity is continuously replenished, up to your maximum limit. After you use some up, it comes back gradually, so there is no boundary on the clock to time your requests against. The refill also stops at the maximum, which means an idle stretch doesn't build capacity beyond your limit. Model your client-side throttling on a steady refill.